An aquarium-care agent works through water chemistry at length, then calls a dosing-table tool. Its developer wants that lengthy reasoning reused on the follow-up call rather than processed afresh, and plans to tag the reasoning block for reuse.

Prompt caching on the Claude API does not allow that tag. Thinking blocks, which hold Claude's reasoning, cannot be marked with `cache_control`. They reach the cache indirectly: when a later API call sends tool results and passes the thinking blocks back to continue the conversation, the blocks are cached as part of that request's content. This behavior occurs even without explicit `cache_control` markers.

The agent therefore needs no marker on the reasoning. It returns the assistant turn unchanged, with its thinking block and tool call, followed by the dosing-table result. Thinking blocks later read from the cache count as input tokens in the usage metrics.